Product demo theaters are host-controlled interactive demo rooms built with Unity and the Zoom Video SDK. They appear as the fourth of five high-level Unity scenarios in the video-sdk skill of the partner-built Zoom plugin for Claude, part of Anthropic's knowledge-work-plugins repository. In a product demo theater, event callbacks drive three kinds of state: the stage, the spotlight and the audience.